Jumping straight to a cheaper Claude model skips the evidence that would justify the move. That evidence comes from the model already in use: run the eval across its effort settings and see whether `low` still passes. A pass permits a move down by exactly one model tier. Testing continues from there a notch at a time, always against the eval, and it ends when the lineup offers nothing cheaper, since the lever has then run out. This procedure is the stepping-down method.